**Q: How do I get Claude Tag to answer our deploy questions without everyone having to tag it? Does each person need to set that up?**

One person can do it for the whole channel. In that channel, tell Claude Tag which kinds of untagged messages to answer and ask it to remember:

```
@Claude remember for this channel: answer questions about the deploy process without waiting to be tagged
```

Claude saves the instruction to channel memory, which it consults when deciding what to do with each message under the default **Respond automatically** option. It applies the instruction to everyone's messages in that channel, not only those of the person who asked. Give the instruction in the channel where you want it to apply.